Claude Mythos 5 is missing from three platform lists for the browser use tool, Claude's toolset for working with webpages in a browser that your application runs. Amazon Bedrock (bedrock-runtime), Claude Platform on AWS, and Microsoft Foundry (hosted on Azure) do not list it for the Messages API. Other platforms do list Claude Mythos 5 for the tool, including the Claude API and the separate Amazon Bedrock option that lacks the bedrock-runtime label.